A developer who wants to adjust one member of the computer tool family in a Claude Messages API request, such as scrolling, waiting, taking a screenshot or zooming, writes an override under that member's name. Members that accept one include `scroll`, `wait`, `screenshot`, `zoom`, `mouse_move`, `middle_click`, `right_click` and `triple_click`. No key is required, and null is accepted for any of them. These overrides go in the `configs` object of the `computer_toolset_20260801` entry in `tools`, where an absent, null or empty `configs` all mean the same thing.

```json
"tools": [
  {"type": "computer_toolset_20260801", "configs": {"zoom": {"enabled": false}, "scroll": null}}
]
```